Splitting a 201-part code corpus among parallel workers and merging their reports afterward was how Anthropic tested delegation on its internal defect-search benchmark. The lead model (Claude Opus 5.5, Claude Fable 5.1, or Claude Fable 5.2, always at `high` effort) invoked the same predefined subagent once per part, up to 25 concurrently, and the subagent stayed at its own model's default effort. Neither dynamic workflows nor inline agents were enabled. Findings were assembled in an extra session run without subagents. The feature behind this setup is Claude Managed Agents multiagent orchestration, type `multiagent_20261001`.